Background tool work in a Claude Messages API async tool loop may need to outlast a long overload or connection problem. In that case, the application should catch those two kinds of error itself and resend the request while calls are running, pausing between attempts and capping them. SDK retries alone cover a shorter period: the 10 in Anthropic's Python tutorial are usually used up in under a minute, unless the API specifies a wait. A final failed retry, or an error the SDK doesn't retry, ends the loop and stops running work. The count is set with `anthropic.Anthropic(max_retries=10)`.